**Briefing for administrators: Box in Claude**

*What it is.* The Box connector, offered in the Claude marketplace, links Claude to the enterprise content that an organization keeps in Box. Users rely on it to find that content, analyze it and create with it from inside Claude.

*Who controls access.* Existing Box permissions and governance controls continue to apply when Claude uses the connector. Administrators also manage which of the connector's tools are available.

*What needs action.* Binary file uploads and downloads have a prerequisite: an administrator must enable the relevant Box MCP Server tools. Until that happens, the requirement for those transfers is not met.

*Tools for files and folders.* Six of the listed tools deal with retrieving, uploading or creating items:

- `get_file_content`
- `get_file_details`
- `get_folder_details`
- `upload_file`
- `upload_file_version`
- `create_folder`

The three whose names begin with `get_` concern a file's content, a file's details and a folder's details. The other three are named for uploading a file, uploading a version of a file and creating a folder.

*Tools for hubs, tasks and identity.* Box hubs are covered by `list_hubs`, `get_hub_details` and `get_hub_items`. Two further tools, `list_tasks` and `who_am_i`, belong to neither the hub group nor the file group.

These eleven names are part of a list of twenty tools on the marketplace page, the rest being search, listing, question-answering and extraction tools.